The Early Reachability Audit, stage 2 of the attack-surface-analysis skill in the Claude Security plugin for Claude Code, is described as "Not a bug-hunting stage." Its aim is to map code that can be reached before authentication, without victim interaction, or before a gating protocol transition. Individual vulnerabilities that turn up during that mapping are treated as a byproduct and not as the goal. The stage also gives Claude a flat network rule: "Never reach out to the internet for any reason."